PDF Tools, a Claude marketplace plugin for working with PDFs in Claude Desktop, keeps its edits local. Its listing describes active-document tracking and automatic backup behavior for same-file mutations, that is, changes made to the same file. The page organization tools take a different route to protecting a document: they save the organized output as a new file, so the original stays intact.